**Converting a search term into a vector**

Lena, a data engineer, has loaded a product catalog into Pinecone and holds a list of search terms that Claude wrote. Pinecone's query takes a vector, and she is unsure how to convert each term into numbers that match what she stored.

The conversion is called embedding, and the Claude Cookbook's Pinecone RAG (retrieval-augmented generation) tutorial does it with Voyage AI. That tutorial was published February 18, 2024, is written in Python, and uses claude-2.1. Each keyword is passed in a one-item list:

```python
query_embed = vo.embed([keyword], model="voyage-2", input_type="query")
```

`vo` is the Voyage AI client, and `input_type="query"` is the setting the tutorial uses for search text. The model is voyage-2, the same model the index was built for: the index was created with `dimension=1024` because voyage-2 embeddings have 1024 dimensions. Lena then passes `query_embed.embeddings` to the Pinecone query.